"How many centimeters is a 6-foot sofa?" a shopper types into a furniture store's chat. The correct answer appears, yet the developer's log shows no commands were run, even though the request to `claude-opus-5-6` offered the sandbox. He wonders whether the setup is faulty.

It is working as designed. Listing the Claude API's code execution tool (for example `code_execution_20250825`), which runs Bash commands and file operations in a container, makes it available without making it mandatory. On supported models such as `claude-opus-5-6`, Claude first evaluates whether running code would help. It answers directly for simple unit conversions, simple arithmetic, well-known math facts, translations, and requests that are factual, conversational or creative.

The chat's code should therefore accept replies with no `server_tool_use` blocks, the blocks that record commands Claude ran. For a borderline question where execution matters, the prompt can ask for it explicitly.